**Literature servers in the Bio-Research plugin**

The Bio-Research plugin from Anthropic labels each of its MCP servers (its data sources and tools) with a category placeholder. Three servers share the `~~literature` placeholder: the U.S. National Library of Medicine, for searching biomedical literature and research articles; deepsense.ai, for bioRxiv and medRxiv preprints; and Consensus, for AI-powered search and synthesis of peer-reviewed research. A fourth provider, John Wiley & Sons, gives access to academic research and publications under the separate `~~journal access` placeholder.